After months of running its own request loop, a data-engineering team on Claude Platform on AWS is moving its pipeline-debugging bot to Managed Agents. The on-call lead can currently add "do not rerun production jobs" partway through a session and wants to keep that ability on Claude Sonnet 5.5.

Mid-conversation system messages are available on this platform through both APIs. In the Messages API, a message with `role` `"system"` is appended to `messages`. In Managed Agents, the app sends a `system.message` event, which applies to that turn and all later turns; the agent's own `system` field cannot change during a session.

The model list is identical for both: Claude Fable 5.2, Claude Fable 5.1, Claude Fable 5, Claude Opus 5.6, Claude Opus 5.5, Claude Opus 5, Claude Opus 4.8, Claude Sonnet 5.6, Claude Sonnet 5.5 and Claude Haiku 5.5. The bot therefore keeps its model.